SEP-2133 (created 2025-01-21) tells Model Context Protocol (MCP) clients and servers how to handle what an extension adds. Any new fields or data introduced as part of an extension SHOULD be treated as untrusted, and both clients and servers SHOULD validate them comprehensively. Extensions are optional additions to the specification that define capabilities beyond the core protocol. SEP-2133 has Final status and is preserved as a historical record, so implementers should check the current MCP specification for authoritative requirements.